**Do I have to write my own AWS request signing to call Claude Platform on AWS, or does Anthropic ship a client?**

Anthropic's SDKs include a dedicated client, currently in beta. It takes care of three things: AWS Signature Version 4 (SigV4) signing, building the base URL from your region, and the `anthropic-workspace-id` header that identifies the workspace a request targets. Its name depends on the language:

| Language | Client |
| --- | --- |
| Python | `AnthropicAWS` |
| TypeScript | `AnthropicAws` |
| C# | `AnthropicAwsClient` |
| Go | `anthropicaws.NewClient()` |
| Java | `AwsBackend` |
| PHP | `Anthropic\Aws\Client` |
| Ruby | `Anthropic::AWSClient` |
| Rust | `aws::Client` |

Capitalization varies: Python spells it `AnthropicAWS`, while TypeScript uses `AnthropicAws`.